Developers should hear from their admin before Claude Code changes how it signs in to the cloud provider, and either of two events can bring that change. For most setups, the trigger is the first Claude Code version that supports the organization's Google, Workforce Identity or Entra ID sign-in. Where the sign-in flow is `broker`, two conditions must both hold: browser sign-in is allowed instead of the broker, and the developer runs version 2.1.345 or later. These rules apply to developers signed in to an organization that set up in-app sign-in in the Enterprise Admin Console.